**Q: Checking my reading of tres-data-collection-commit: picking the full collection option sends `balancesOnly` as `false`, correct?**

Correct. In Step 2, this skill from the TRES Finance plugin for Claude Code asks the user "What do you want to collect?", using the `AskUserQuestion` tool if it is available and plain text otherwise. The answer maps to the GraphQL parameter `balancesOnly`:

| User choice | `balancesOnly` |
|---|---|
| Full data collection | `false` |
| Balances only | `true` |

Full data collection brings all transactions and current balances into Tres Finance, while balances only brings in current balances with no transactions.